A freelance editor named Tomás works inside a client's Slack workspace. Colleagues get answers from the AI assistant in channels, but his direct messages come back with "Claude Tag has been turned off for your Claude organization". The client's admin insists that the setting is on.

Both can be right. Claude Tag, the feature that brings Claude into Slack, sends this reply on channel mentions, DMs and `@Claude connect`, with a parenthetical that identifies an organization. For a channel mention, it points to the organization the Slack workspace is connected to. In a DM, it names the organization that the user's connected claude.ai account belongs to, because that organization's setting failed the check. The **Enable Claude Tag in Slack** switch that matters is the one in the organization the parenthetical points to, so Tomás should take the problem to an Owner there.